HIPAA status for Claude Managed Agents (beta) is not eligible. The status applies to all Managed Agents sub-features, so it includes session threads, the per-agent threads of a multiagent session. Three endpoints fall under this data handling status: `/v1/agents`, `/v1/sessions`, and `/v1/environments`.